Amara's product catalog server looks very fast when she hammers it with the same lookup a thousand times, but shoppers report slow answers. A server that caches results or dedupes identical requests looks far faster under one fixed argument than under real traffic.

Load testing in the MCP Inspector offers two ways to vary each call's arguments. Placeholders such as `{{seq}}` are filled in per call, and `--load-args-file` supplies one argument object per line of an NDJSON file:

```bash
# a distinct id per call, and a random page from 1 to 50
mcp-inspector --cli <server> --method tools/call --tool-name lookup \
  --tool-arg id=user-{{seq}} --tool-arg page={{rand:1-50}} --load --load-requests 1000

# one argument object per line of args.ndjson, in turn
mcp-inspector --cli <server> --method tools/call --tool-name search \
  --load --load-args-file args.ndjson --load-duration 30
```

The two can be used together, so Amara can list realistic queries in the file and still add a placeholder to each call.